**When to use `acceptEdits` in Claude Code**

Claude Code's `acceptEdits` permission mode suits a workflow in which review comes after the change. On your computer, Claude creates and edits files in the working directory without prompting, and you then inspect the result in your editor or with:

```bash
git diff
```

Choose this mode when approving each edit inline, one prompt at a time, isn't how you want to check Claude's work. It fits iterating on code that you are reviewing yourself.